`/supervisor-review-queue` is a professor's command in Claude for Law School Clinics, a plugin from Anthropic's anthropics/claude-for-legal repository. It lists the work that is waiting and lets the professor approve it, edit it or return it. The command is optional: it applies only when the clinic has enabled formal review, which is one of three supervision models that the plugin supports.